# Worked example: four accounts through the audit-support skill

Suppose a reviewer is working through revenue, accounts receivable, accounts payable and accrued liabilities using the audit-support skill from the finance plugin in Anthropic's knowledge-work-plugins repository. The skill supports SOX 404 control testing but gives no audit or legal advice.

**Scoping.** The reviewer applies the skill's qualitative factors for significance. Revenue recognition is named as complex accounting, beside derivatives and pensions. Revenue is also named as susceptible to fraud, beside cash and related-party transactions. For all four accounts the reviewer also asks about prior misstatements or audit adjustments, significant management judgment or estimates, and whether the account is new or its process has significantly changed.

**Assertions.** The skill lists these key assertions:
- Revenue: occurrence, completeness, accuracy, cut-off.
- Accounts receivable: existence, valuation (allowance), rights.
- Accounts payable: completeness, accuracy, existence.
- Accrued liabilities: completeness, valuation, accuracy.

**Design effectiveness.** For a revenue control, the question is whether it is properly designed to prevent or detect a material misstatement in the relevant assertion. The reviewer performs a walkthrough, tracing one transaction end-to-end, and confirms that the control sits at the right point in the process and addresses the identified risk. The skill calls for this at least annually or when processes change.

**Targeted (judgmental) selection.** Period-end transactions are picked because the skill links them to cut-off risk. Its other criteria are high dollar amounts above a defined threshold, unusual or non-standard transactions, related-party transactions, manual or override transactions, and new vendor or customer transactions. Each pick receives a documented rationale.